**The regional revenue script, line by line**

The regional revenue script is a typical batch loop for programmatic tool calling, the Claude API feature where Claude calls tools from Python code (code execution tool `code_execution_20260120` or later). A supported model such as Claude Opus 5.6 writes code of this shape:

```python
regions = ["West", "East", "Central", "North", "South"]
results = {}
for region in regions:
    rows = json.loads(await query_database({"sql": f"<sql for {region}>"}))
    results[region] = sum(row["revenue"] for row in rows)

top_region = max(results.items(), key=lambda item: item[1])
print(f"Top region: {top_region[0]} with ${top_region[1]:,} in revenue")
```

Each pass queries one region, parses the JSON into rows and stores the revenue sum in `results`. The `max` call compares those sums, and the `print` reports just the winning region with its revenue.